**Since the tool runner executes tools automatically, I figured its messages only contain Claude's text. Can I `echo $block->text` for everything in PHP?**

Check the block type first, because tool calls are visible too. When you iterate the beta tool runner in the Anthropic PHP SDK, each yielded message's `$message->content` can hold both text and tool calls. Two classes in `Anthropic\Beta\Messages` tell them apart: `BetaTextBlock` carries `text`, and `BetaToolUseBlock` carries `name`, the tool Claude called. With `$runner` as the value returned by `$client->beta->messages->toolRunner(...)`:

```php
use Anthropic\Beta\Messages\BetaTextBlock;
use Anthropic\Beta\Messages\BetaToolUseBlock;

foreach ($runner as $message) {
    foreach ($message->content as $block) {
        if ($block instanceof BetaTextBlock) {
            echo $block->text, "\n";
        } elseif ($block instanceof BetaToolUseBlock) {
            echo "[Tool call: {$block->name}]\n";
        }
    }
}
```

A call to a tool named `get_weather` prints `[Tool call: get_weather]`.